# Porting Guide: Carrying a Null Fallback Speed Out of Python

A prototype written with the Anthropic Python SDK often holds one small detail that a port to another language must preserve. In this prototype, the refusal fallback middleware sends a refused Claude Opus 5.5 fast mode request to Claude Opus 4.8 at standard speed, and `response.model` names the model that answered:

```python
from anthropic import Anthropic, BetaRefusalFallbackMiddleware

fallbacks = [{"model": "claude-opus-4-8", "speed": None}]
client = Anthropic(middleware=[BetaRefusalFallbackMiddleware(fallbacks)])

response = client.beta.messages.create(
    model="claude-opus-5-5",
    max_tokens=1024,
    speed="fast",
    messages=[{"role": "user", "content": "Explain stack canaries."}],
)
print(response.model)
```

The detail is the explicit null in `{"model": model, "speed": None}`. In client-side fallback, dropping the field is not equivalent, because an entry without `speed` retries at `"fast"`.

TypeScript and Ruby stay close to the Python shape. TypeScript writes `{ model, speed: null }`, and Ruby writes `{model: model, speed: nil}`.

C# and PHP build a `BetaFallbackParam`. In C#, the entry is `new BetaFallbackParam(model) { Speed = null }`. In PHP, it is `BetaFallbackParam::with(model: $model)->withSpeed(null)`.

The other three SDKs each have a distinct form. Java calls `.speed(Optional.empty())`, Rust uses `Nullable::Null`, and Go passes the null through `ExtraFields: map[string]any{"speed": nil}`.

A port that also moves to Microsoft Foundry has to revisit the model names. Fast mode on Foundry comes with its own model IDs. For client-side fallback or a hand-written retry there, each fallback should be a deployment of a different model, named without `-fast`.